**I'm new to Zoom integrations. Does Anthropic's knowledge-work-plugins repo have anything that lists the Zoom Phone endpoints?**

Yes. The Zoom plugin, found at `partner-built/zoom-plugin` in Anthropic's knowledge-work-plugins GitHub repository, includes a Zoom Phone API reference at `skills/rest-api/references/phone.md`. It is an endpoint inventory that mirrors Zoom's official API Hub OpenAPI document, and its base URL is `https://api.zoom.us/v2`.

Endpoints are grouped by tag. Among the groups are Phone Devices with 11 operations, Phone Numbers with 8, Phone Plans with 2, Phone Roles with 11, Private Directory with 4, Provider Exchange with 5 and Provision Templates with 5. The file is meant for endpoint discovery, and it advises checking the API Hub operation page for exact scopes before implementation.